Someone who wants a mod (a plugin with a hooks module) from the anthropics/claude-code-playground repository for only one Claude Code session can get it in three commands, on Claude Code 2.1.287 or later. The first fetches the repository, the second enters the folder where the mods are kept, and the third launches Claude Code with the chosen mod:

```bash
git clone https://github.com/anthropics/claude-code-playground.git
cd claude-code-playground/claude-code/mods
claude --plugin-dir ./token-weather
```

The example uses `token-weather`, and the flag that points Claude Code at it is `--plugin-dir`.